Priya, a research lab coordinator, used to message people separately for their availability, because she worried that a busy Slack thread would pull Claude in five directions while it searched her calendar for a group meeting.

She can keep the conversation in the channel. Her calendar is a personal connector, a tool added to her own claude.ai account, and Claude Tag (Claude in Slack) can use it once she allows it. While Claude works on that task, it is designed to take direction from Priya, the member who requested it. Other people's messages in the thread reach Claude as information about the task, not as instructions. A postdoc's reply that he's away Thursday is something Claude can take into account, while the direction stays with her. If Priya wants the search changed, she says so herself. Personal connectors in channels are on for every Team plan organization.